**Support reply: "We asked for short advice and got long advice"**

Thanks for sharing your prompt. You use the beta advisor tool (`advisor_20260301`) on the Claude Messages API, where your executor model consults a stronger advisor model during a task, and your system prompt says "The advisor should answer in 80 words or fewer." We suggest two changes.

First, speak to the advisor in the second person. It receives your system prompt and user messages as quoted context describing the executor's task, and it obeys an instruction aimed at it far more reliably than a sentence written about it. Of the placements Anthropic tested, a line in the user message worked best:

```text
(Advisor: please keep your guidance under 80 words. I need a focused starting point, not a comprehensive plan.)
```

Second, leave headroom. Even a well-placed word limit is a request that the advisor may overrun, so ask for roughly 80 percent of the length you can accept. If 80 words is your true ceiling, write 64. Your framework can prefix the line once and keep it there.

Expect a side effect. In Anthropic's testing, this line raised the number of times the executor consulted the advisor, but each consult was shorter and total cost dropped. For the best balance of cost and quality, combine it with the timing guidance in Anthropic's suggested system prompt for coding tasks, or with the alternative block for coding-heavy Claude Haiku 4.5 executors if you substituted that one.

If cost or latency needs a guaranteed bound, wording cannot provide it; set `max_tokens` on the advisor tool definition, which is a hard ceiling. The prompt line suits cases where you want brevity without risking a cut mid-thought, and the two can be used together.